Keeping the claude-cookbooks research agent available on Modal for longer than a demo takes monitoring that the operator sets up, since Modal performs no health probe itself. Anthropic's Modal hosting guide recommends watching the agent and creating a new sandbox once it no longer responds. The endpoint to point that monitoring at is the agent's `/health`.